An Android app embedding a Zoom meeting can ask three questions about AI Companion: whether it is enabled for this meeting, which features are available, and whether one particular feature is available. The partner-built Zoom plugin for Claude answers them with `isAICompanionEnabled()`, `getAvailableFeatures()` (a `List<AICompanionFeature>`) and `isFeatureAvailable(AICompanionFeature.SMART_SUMMARY)`, where the constant refers to the automatic meeting summary. All three methods belong to the Zoom Meeting SDK's `InMeetingAICompanionController`, held here as `aiController`.

```java
boolean isEnabled = aiController.isAICompanionEnabled();
Log.d("AICompanion", "Enabled: " + isEnabled);

List<AICompanionFeature> features = aiController.getAvailableFeatures();
for (AICompanionFeature feature : features) {
    Log.d("AICompanion", "Feature available: " + feature.name());
}

boolean hasSummary = aiController.isFeatureAvailable(AICompanionFeature.SMART_SUMMARY);
```